**I have a connector that works great on claude.ai. I assumed it follows me everywhere, but Claude in our Slack channel says it has no access. Why?**

The place you message Claude decides which connectors apply. In a channel, a Claude Tag session uses the connections an admin attached to that channel. It can also use your personal connectors there, but only for your own tasks and only after you allow it. A one-to-one DM works differently: it runs on your own claude.ai account and uses that account's connectors. For the channel, either ask your admin to add a connection for the service or allow Claude to use your personal connector for your tasks.